**One `wag` credential per account, one vault each**

A `wag` credential (workload authorization grant, beta) serves one account when several accounts share an MCP server URL. A Claude Managed Agents session uses a single credential for each server URL, so accounts like `acme-prod` and `acme-sandbox` on an issue tracker each need their own credential, kept in separate vaults, with `aud_tenant` set to that account's identifier. A session should reference only the vault of the intended account.